A mismatch in authorization schemes explains why Anthropic's Sentry autofix quickstart relies on OAuth for its Claude Managed Agents sessions. A vault credential of type `static_bearer` sends `Bearer`, whereas user tokens reach the hosted Sentry MCP server only in the form `Authorization: Sentry-Bearer`, so a pasted API token is turned away. The OAuth grant is saved to the vault by `npm run sentry-login`, and the credential type should stay as it is. Skipping that login, or pointing it at another vault, produces the exit message "no Sentry credential"; a fresh run stores a credential in place of any old one.